**How collaboration around AI grew at GitLab**

A collaborative environment around AI use developed at GitLab as team members passed along links showing colleagues what they had done. Taylor McCaslin, the company's product lead for AI and ML tech, called the collaboration aspect "very powerful." Anthropic's case study of GitLab's Claude Enterprise adoption attributes this environment to one capability: being able to share specific Claude chats.